Choosing an agent's tools and adjusting the behavior of built-in tools are handled by two different options in the TypeScript Agent SDK. For the choice, list tool names in an array, or ask for Claude Code's default set with `{ type: 'preset', preset: 'claude_code' }`; either value goes in `tools`. For the behavior of built-in tools, pass a `ToolConfig` value as `toolConfig`.

```typescript
const options = {
  tools: ["Bash", "Skill"],
  toolConfig: myToolConfig, // a ToolConfig value
};
```